The sole litigation lawyer in a manufacturer's legal department oversees a dozen disputes run by outside firms and reports to the board. He wants his setup file to reflect that work rather than questions about client fees.

If he picks the `in-house` role in the cold-start-interview skill of the litigation-legal plugin (GitHub repository anthropics/claude-for-legal), the skill has Claude write the full in-house practice profile, the configuration file every matter intake reads from. It contains four parts: Company profile; Risk calibration, with rows for ASC 450 (an accounting standard), reserves and board memos; Outside counsel bench; and Board/audit committee memo.

Sections that exist only for solo practitioners, namely fee structure, retainer and contingency, are omitted or marked N/A, because the skill gates the profile's sections by role and those belong to the solo structure.